**Q: Placeholder swapping for env-var secrets is exactly what I want, but our sandboxes are self-hosted. Any route to the same result?**

There is, though you operate it yourself. In Claude Managed Agents (beta, header `managed-agents-2026-04-01`), an `environment_variable` vault credential puts an opaque placeholder in the sandbox and substitutes the real secret at egress, so the agent never sees the value. That credential type is not yet supported with self-hosted sandboxes.

To reproduce the behavior in a self-hosted setup, run your own proxy that replaces the placeholder values with the real secrets at egress, as outbound requests leave the sandbox.